`build-report-lite.mjs` and the full viewer (`build-report.mjs` plus `lib/`) are the two report builders that can be copied into an eval committed through `/claude-api build-eval`. The lite one, found at `shared/evals/report/build-report-lite.mjs`, weighs 15 KB and has no dependencies, and placing it in the committed eval directory makes the eval fully self-contained. The full viewer comes to about 1 MB and is offered only when its files are on disk.